Lucía's documentation agent rewrites help pages for a software company. She wants two things from her own code: a check that can stop a change ahead of time, and a note in a change list only once the edit has actually gone through. Her first attempt did both at the same moment and recorded edits that never happened.

In the Claude Agent SDK, hooks are callback functions that run on agent events, and the event she chooses sets the timing. `PreToolUse` runs before a tool call, so the check belongs there. `PostToolUse` runs after a tool call succeeds, which suits the change list. In Python, with two callbacks she wrote herself:

```python
options = ClaudeAgentOptions(
    hooks={
        "PreToolUse": [HookMatcher(matcher="Write|Edit", hooks=[check_change])],
        "PostToolUse": [HookMatcher(matcher="Write|Edit", hooks=[record_change])],
    }
)
```

The `"Write|Edit"` matcher limits both hooks to the Write and Edit tools.